**Letting a blocked command through in Claude Desktop**

When Auto mode stopped a command in a Code session, someone on a third-party deployment might still want that command to run. Claude Desktop gave them a way on December 17, 2026, in version 19.39161.1: the app began asking whether to allow it. No such question came up in scheduled runs. The mechanism was a new permission prompt in the Code tab, triggered by the Auto mode block.